**I've already locked down hosts. Anything else that shrinks where the secret can land?**

*Hardening pass on our Claude Managed Agents vault. Each environment-variable credential has a short `allowed_hosts` list.*

Restrict which part of the request receives the secret. When creating the credential, set:

```json
"injection_location": {"header": true}
```

On create, the omitted `body` defaults to `false`, which makes the credential header-only. Most services take an API key from a request header, so this usually suffices. Bodies are the broader exposure surface because they're often assembled from content the agent is working with. Confirm first that the service doesn't read its key from a form or JSON field, since the literal placeholder would then be sent there unsubstituted.